The header `anthropic-beta: files-api-2025-04-14` is no longer needed, since the Claude Files API is out of beta, but requests that include it keep working and keep the beta shapes. Under it, a list response looks like `{ data, has_more, first_id, last_id }` and pages with `before_id` and `after_id`. File objects come back without `expires_at`, and an upload must set `Content-Type` on the file part. Moving off the header is optional.